**Why do my MCP tasks get cancelled in VS Code when they ask for input?**

An MCP task is a long job that an MCP server runs itself, and it can ask you a question while running. In the Claude Code VS Code extension and in local desktop app sessions, Claude Code asks the server to cancel the task if you decline the question or if no form or prompt opens. Setting an `Elicitation` hook that accepts the request avoids this. The exception is a claude.ai connector's task in the desktop app, which shows its question on a card instead. Run other question-asking tasks in a terminal session. A form can open in VS Code on Claude Code v2.1.346 or later, and a desktop prompt can open while Claude is still replying.